**Marketplace hosted outside github.com, or on an unusual port**

A URL on another Git host, or a GitHub URL with port 8443, gets `400` instead of a validation report. The URL-based check in the Claude Enterprise Plugins API, `validate_repository`, takes only `https://github.com/{owner}/{repo}` as `repository_url`, optionally ending in `.git`, with no port except 443 or 80. Deeper paths like `/tree/main`, embedded credentials, values over 2,048 characters and a missing URL are refused too, as are non-object bodies and fields other than `repository_url` and `ref`. Content on another host can be zipped and sent to `validate_archive`.